A marketing tool generates short ad headlines and stores them in a column that fits 30 characters. The developer put a length cap in the JSON schema, the Claude API took the request without complaint, and an overlong headline later broke the insert.

```json
{ "type": "string", "maxLength": 30 }
```

This matches how Claude structured outputs treat length keywords. The API accepts `minLength` and `maxLength` but doesn't enforce them, so no error signals that the cap has no effect. Numerical constraints such as `maximum` behave differently and return a 400 error.

String lengths have to be checked in the application's own code. In Python, the tool can test each headline before saving it:

```python
if len(headline) > 30:
    raise ValueError("Headline too long")
```